# Questions and Answers on Signal Quality in scvi-tools Models

These answers follow the troubleshooting guide in the scvi-tools skill of the Bio-Research plugin, published in Anthropic's GitHub repository anthropics/knowledge-work-plugins. Variables beginning with `adata` are AnnData objects.

**Is there a gentler way to register batches than `batch_key`?**
The guide says that a categorical covariate is less aggressive. It offers `scvi.model.SCVI.setup_anndata(adata, layer="counts", categorical_covariate_keys=["batch"])` as one way to counter over-correction, the loss of biological signal during integration.

**What can be done about noisy protein values in totalVI?**
Use the denoised values, which are the second item returned by `get_normalized_expression`. Then print the mean of each isotype control, since these should have low expression.

```python
_, protein_denoised = model.get_normalized_expression(return_mean=True)
for i, name in enumerate(adata.uns["protein_names"]):
    if 'isotype' in name.lower():
        print(f"{name}: mean={adata.obsm['protein_expression'][:, i].mean():.1f}")
```

**What should be checked when DestVI deconvolves spatial data poorly?**
Count the genes shared by the reference and the spatial data; the guide wants more than 1000. The reference should match the tissue and include every cell type expected in the spatial data, and `adata_ref.obs['cell_type'].value_counts()` serves as the check on its quality.

**How is poor label transfer in scANVI handled?**
Start with the distribution of `cell_type` labels. Cells with a `prediction_score` under 0.5 are low-confidence and get the label "Unknown". The guide also trains scVI longer first, with `scvi_model.train(max_epochs=300)`, builds scANVI through `scvi.model.SCANVI.from_scvi_model(scvi_model, labels_key="cell_type")`, and runs `scanvi_model.train(max_epochs=100)`.